The BoldTrail BackOffice plugin for Claude has three stated uses on its claude.com marketplace listing. It is used to track real estate transactions, to send documents for e-signature, and to keep checklists and commissions moving. According to the listing, this work happens through the connected BoldTrail BackOffice integration.